Olu, a platform engineer at an online furniture retailer, copies an encryption key's identifier from an old configuration file into a Claude API request. The call fails, and since the request has several fields, he is unsure which value is wrong.

The error is HTTP 400 with the code `external_key_not_found`. The Claude API beta reference says this code means the organization has no active External Key with this ID, where an External Key is a key held by a key management service. The word "active" matters: the ID has to match an External Key that is active in Olu's organization.

To locate the bad value, Olu reads the error message, which names the field. The `details` field is a `BetaExternalKeyNotFoundErrorDetails` object whose `error_code` is `"external_key_not_found"`.